Whenever a property management firm takes on a building, it opens a similarly named Slack channel, and Claude's tenant-support setup applies there by name. A developer has been editing that setup by hand, believing name-based matching puts it beyond scripts.

The matching is a Claude Tag channel rule, which applies a Bundle (instructions, repositories, plugins, credentials, and domain entries) to channels by name. It doesn't stop the Claude Tag API (beta, Claude Enterprise only) from changing the Bundle. Neither do attachments to channels, group direct messages, workspaces, or Slack defaults, which are Claude Tag's **Slack** page in claude.ai. The developer can script the edit, for example by sending `instructions` to Update Bundle, provided the Bundle has no unsupported attachment, such as one to a project.

The rule matters for deletion in claude.ai: only an organization owner can delete a Bundle that a channel rule applies. A Claude Tag admin can't.